A slow tool run or a user who steps away mid-chat lengthens the interval between two Claude API calls. That interval, tool execution and human pauses included, has to stay under the lifetime of a message thread for the thread to be useful. A message thread is the feature that lets later calls in a conversation upload only new messages, so compare real gaps with how long a thread lasts before adopting it.